**Server has lots of skills. Does `skills/list` return everything at once? Can I cache it?**

Not necessarily all at once, and yes, you can cache it. The `skills/list` operation in the Model Context Protocol (MCP) Skills extension (`io.modelcontextprotocol/skills`) supports both pagination and caching.

For pagination, look for `nextCursor` in the response. When it is present, send another `skills/list` request and pass that value as `params.cursor` to retrieve the next page. Note that the field names differ: the response says `nextCursor`, and the request says `cursor` inside `params`. Every follow-up request MUST still include the required request metadata.

For caching, each result carries `ttlMs` and `cacheScope`, which describe freshness and sharing.